A communications officer opens a speech-drafting chat that she brought into Claude Desktop from Claude for Government Web, the web app. She types a follow-up and sends it, and a prompt appears before the conversation goes on. The next day the same prompt shows up in a different old chat, and she suspects a fault.

This is expected. The first time you send a message in an imported conversation, Claude Desktop shows a **Resume imported session?** prompt and asks you to confirm. Selecting **Trust and resume** continues the conversation.

The confirmation applies to each imported conversation separately, which is why she met it twice. For every imported chat she wants to pick up again, she sends a message and selects **Trust and resume** at that first prompt.